`small-business/shared/currency-and-locale.md` is a file in Anthropic's knowledge-work-plugins GitHub repository that sets the currency, country and financial-year rule for the whole Small Business plugin. It applies to every skill that emits an amount, a date in prose, or a period such as "this quarter" or "year to date." The file declares the plugin global: nothing a skill emits assumes US dollars, a calendar-year business or US tax law, unless the business context says the business is in the US.